**Porting from PHP to C#: does the field name change?**

*Our PHP code sets `asyncTools` when it creates a Claude Managed Agents session. We're moving to C#, and a teammate insists the real name is `async_tools`. Who's right?*

Each name is right in its own place, and C# uses a third spelling. The session field for async tools is `async_tools` in the API. The Java and PHP SDKs call it `asyncTools`, and the C# and Go SDKs call it `AsyncTools`, so your C# port needs `AsyncTools`. Managed Agents is in beta, with the beta header `managed-agents-2026-04-01`.